Five file tasks come up around a Claude Managed Agents session: sending a file in, seeing which files exist, reading a file's metadata, fetching its content, and removing it. Each task has one operation in the Files API. Sending is `upload`, seeing is `list`, reading metadata is `retrieveMetadata`, fetching content is `download`, and removing is `delete`. The last three take a file ID. In the TypeScript SDK all five methods sit in the beta namespace, under `client.beta.files`.